**`workers_polling` and custom workers on Google Cloud**

`workers_polling` is the queue statistic used to verify that a worker is connected to a Claude Managed Agents (beta) self-hosted environment. On Claude Models on Google Cloud (Anthropic managed), where you write your own worker, the check counts a worker only if it sends the `Anthropic-Worker-ID` header. Assign each worker an ID that no other worker uses, and have it repeat that same value in the header on every poll for work.